An endpoint detection and response (EDR) sensor that is already installed in the Claude Cowork virtual machine stays there after an admin withdraws the configuration that put it in. What changes is that Claude no longer runs the sensor package on subsequent starts of the virtual machine. This is the effect of removing the MDM settings for the Cowork EDR integration on Claude Desktop, which Team and Enterprise plans can use in beta.